**I want to block device-code sign-in for Claude's Microsoft 365 connector. Can I just target a Conditional Access policy at its app registration?**

That scope won't block it. Conditional Access looks at the resource a token is requested for, not at the client making the request, so a policy aimed at the connector's app registration can't stop the flow. Scope the policy to **All resources** instead.

The issue arises because the Claude Desktop connector in Claude for Government needs **Allow public client flows** set to **Yes**, and that setting also permits the device-code flow, which attackers can abuse for phishing. Blocking it is safe for the connector, which works with the flow either blocked or allowed.